**Q: Some of our recorded workflows should be followed to the letter, others loosely, and a few are really long. Is there a recommended way to control how closely Claude sticks to a demonstration?**

Anthropic's article "Best practices for computer and browser use with Claude" (May 13, 2026) suggests supporting a strictness parameter that you include in the playback context prompt, the text that explains the recorded demonstration to Claude. It describes three modes: Strict, Adaptive and Goal-oriented. Anthropic gives two reasons for offering them. Workflows differ in how much adherence to the recording they need, and some are so long that they consume a significant amount of input tokens, which degrades latency and increases cost. The suggestion applies to the Claude 4.6 family and Opus 4.7.